**`error.type` is ambiguous between 400 and 409 in the Compliance API**

`error.type`, the type field in a Claude Compliance API error body, holds `invalid_request_error` for 400 Bad Request and for 409 Conflict alike. An error handler that branches on this field alone will treat the two as one case, so it must read the HTTP status code as well. Status 409 means that the request was well-formed and authorized but conflicts with the current state of the resource, such as a project that still has chats attached when a delete arrives.